**Discovery interviews and prototype tests compared**

Anthropic's Founder's Playbook, a guide for founders of AI-native startups, describes two ways of learning from potential users during the Idea stage, the validation period before a founder commits to building a product.

| | Discovery interviews | Prototype test |
|---|---|---|
| Purpose | Establish that the problem is real | Ask potential users to engage with the proposed solution |
| What is prepared | Questions drafted by hand, then audited by Claude | A lightweight prototype generated with Claude Code |
| Timing | Earlier in the stage | Once there is a validated hypothesis and a stress-tested solution concept |

Interviews depend on the questions asked. The playbook has founders ask Claude to flag drafts that are leading, future-facing, too broad, or likely to produce a socially desirable answer instead of an honest one, and to propose a follow-up probe for the two or three moments most likely to generate deflection. Interviews also need interpretation. After a batch, the founder runs all the notes through Claude Cowork, the Claude workspace for research and analysis, to bring out recurring themes, contradictions and the strongest signals in both directions. Claude is then asked to flag where the founder's own reading might be pattern-matching to what they want to hear.

The prototype is built with Claude Code, the agentic coding environment, and covers only the minimum surface area needed to get a genuine reaction from a real human. It serves as a functional sample for customer and investor conversations and is not yet a real-world product. The playbook argues that real users reacting to something they can actually touch will tell a founder things that a dozen problem-solution discovery interviews couldn't.